**Q: I'm new to the Anthropic Python SDK repo and went looking for the platform clients under `lib/`, but those modules seem nearly empty. Where's the real code?**

It is in `src/anthropic/_cloud_clients/`. According to CLAUDE.md, the contributor guide of anthropics/anthropic-sdk-python, the SDK's code generator writes the platform clients (classes such as `AnthropicAWS`) to that directory and writes their tests to `tests/cloud_clients/`. The modules of the same names in `lib/` only re-export them, which explains what you saw. The guide also sets the layout for adding one: a new platform client gets its own package, containing `_client.py` and an `__init__.py` that exports only the client classes.